The Turbooffice plugin for Claude, which works real estate deals held in TurboOffice, lists skills that include account, agreement-terms, cma, contract, deal and forms. Each skill covers one area of work. The account skill concerns the user's own account, agreement-terms a deal's pricing and agreement period, cma the pricing of a home, contract an existing offer, deal the deal itself with its clients and photos, and forms the paperwork in the brokerage's library that no other skill composes.